The UI5 Modernization plugin, listed in the claude.com plugin marketplace, provides a structured workflow of five phases for SAPUI5 and OpenUI5 applications. According to its listing, the workflow upgrades a UI5 app to manifest version 2.0.0, with a minimum framework version of 1.136.0. The command `/modernize-ui5-app` runs all five phases from end to end.